Full page privileges are the reason JavaScript execution in Claude's browser use tool belongs only in sessions that hold no credentials. If the session is free of credentials, the task really requires JavaScript, and your application's executor for browser actions implements it, the Claude API request can switch on the off-by-default member, `javascript_exec`, through `configs`:

```json
{"type": "browser_toolset_20260801", "configs": {"javascript_exec": {"enabled": true}}}
```